Jentic, a Claude marketplace listing for searching more than 10,000 APIs, can be used to find an API by use case. Its listing illustrates this with the prompt "I need to send transactional email at scale. Which APIs fit, and how do they price?" The example states a need, sending transactional email at scale, and asks both for fitting APIs and for their pricing.